**Scheme, port and final slash all count**

Two URLs can point to the same identity provider and still be different strings. One may end in `/`, name another port, or start with another scheme. Claude Platform's Workload Identity Federation fails verification over any such difference, even one character long. When an exchange is denied, decode the JWT and compare the two values byte for byte: the token's `iss` claim and the issuer's registered `issuer_url`.